**Four mistakes that make the Analytics API return 400**

The Claude for Government Analytics API is off by default, and until the **Analytics API** setting is on, calls return 400 `The analytics API is not enabled for this organization.` Leaving out the `anthropic-beta` header, which the beta requires, yields `beta_header_required`. Parameter names need checking, `[]` included as in `group_by[]`, when the message is `Extra inputs are not permitted`. Timestamps take the form `2026-10-01T00:00:00Z`, with any `+` in an offset written as `%2B` in a hand-built URL, which resolves `must be an RFC 3339 timestamp with a UTC offset`.